Priya runs the build machines for a logistics company, and developers tell her that Claude keeps pausing for approval when it should be working on its own. Their cloud sessions run in a Claude Code self-hosted environment, meaning on runners inside the company network (public beta on Team and Enterprise plans).

Auto mode's server-side classifier review may not be reaching those sessions. Without it, a session can stop for approval, have actions denied, or fall back to classifier requests that some accounts are billed for. With Claude Code v2.1.341 or later on the runner and in the session, Priya runs a test session in auto mode and searches the runner's log for `auto mode server check`. A line ending `off reason=<reason>` means at least one model request in that session went without the review. The reason determines the fix. The line's wording can change in any release.